Marketing copy has to be generated before it can be translated into other languages. Similarly, a document can start as an outline that is validated against criteria, with the full text written from the approved version. Anthropic's "Building Effective AI Agents" guide offers both as examples of effective sequential workflows. More generally, it suggests sequential orchestration for progressive refinement like draft-review-polish, for stages that cannot run in parallel, for data transformation pipelines whose stages depend on value added earlier, and for multi-stage processes with clear linear dependencies.